**How to find removed request parameters with four searches (`anthropic` Python SDK 0.x to 1.x)**

The request parameters that break in 1.x are the sampling arguments (`temperature`, `top_p`, `top_k`) and dict-valued or TypedDict-valued `output_format`. Plain text searches locate them.

1. **Search for `temperature=`, `top_p=` and `top_k=`.** Hits on Messages methods raise `TypeError` in 1.x. Delete them unless the call qualifies to keep the setting (API version `2023-06-01`, an accepting model, code that depends on it).

2. **Search for the quoted keys `"temperature"`, `"top_p"` and `"top_k"`.** This catches the per-request `params` dicts of `messages.batches.create()`. The SDK itself raises nothing for these, since it forwards the key at runtime. Only a type checker objects, because the `params` TypedDict no longer lists the key.

3. **Search for `output_format`.** Look at the value. A class name stays on the helpers that take a type. A dict such as `{"type": "json_schema", ...}` moves to `output_config={"format": {...}}`. Left alone, the dict fails in one of two ways. On `beta.messages.create()`, `beta.messages.count_tokens()` and batch params, the parameter does not exist any more. On `messages.stream()`, `beta.messages.stream()` and `messages.count_tokens()`, it exists but a dict raises `TypeError`.

4. **Repeat the first two searches in the test directory.** A test whose sole purpose was to confirm that a sampling parameter passes through should be retargeted instead of removed. `stop_sequences`, `metadata`, `service_tier` and `max_tokens` remain Messages parameters in 1.x, and asserting on any of them keeps the test meaningful.

Running `pyright` or `mypy` with 1.x installed gives a cross-check on the list.